**Q: First steps for RTMS with AI, per the Zoom plugin?**

Two steps, in order. The AI Integration guide in the Zoom plugin, found in the partner-built folder of Anthropic's knowledge-work-plugins repository, begins its RTMS setup (RTMS provides real-time media access to a Zoom meeting) by configuring an RTMS app in the Marketplace. Three streams are enabled there: audio, video and transcript.

The second step is to handle a webhook, because that is how your app obtains the connection details. The guide's example marks both steps in comments:

```javascript
// 1. Configure RTMS app in Marketplace
// Enable: Audio stream, Video stream, Transcript stream

// 2. Handle webhook to get connection details
```